**Our go.mod pins an older Anthropic SDK, and I want to start storing documents with Claude's Files API. Do I need to upgrade, and is there an opt-in flag to send?**

Check that your Claude API Go SDK is at version 1.65.0 or later, and upgrade if it is below that. The Files API has left beta, so no opt-in is needed: you call it through `client.Files` and send no beta header at all. That header-free route is the part that requires 1.65.0.

Examples or older code that attach `files-api-2025-04-14` date from the beta period, when that string was the beta header for the Files API. New Go code should leave it off and use `client.Files` directly, starting with `client.Files.Upload` to store a file.